The file names are right and the formatting is tidy, yet Kwame, who manages a warehouse, suspects that the body of his Claude skill for stock reports is thin. It says roughly "handle the report well" and little else. What should the written content include?

Alongside its naming and format rules, the "During development" checklist in Anthropic's Complete Guide to Building Skills for Claude has four items about content:

- Instructions are clear and actionable.
- Error handling is included.
- Examples are provided.
- References are clearly linked.

Kwame's draft misses all four, so he works down the list in his SKILL.md file. He replaces the vague sentence with concrete steps, adds what to do when a stock figure is missing, includes a sample report, and links clearly to the reference material that the skill relies on. The checklist is meant for validating a skill before and after upload.